`name`, `issuer_url` and `jwks` are the fields of an on-premise Kubernetes federation issuer in Claude API Workload Identity Federation (WIF). An issuer with pasted keys looks like this:

```json
{
  "name": "onprem-k8s",
  "issuer_url": "https://kubernetes.default.svc.cluster.local",
  "jwks": {
    "type": "inline",
    "keys": [{ "kty": "RSA", "kid": "...", "n": "...", "e": "AQAB" }]
  }
}
```

Because the JWKS type is `inline`, Anthropic makes no attempt to reach the address in `issuer_url`. The value is compared with the `iss` claim of the pod's JWT and has no other use in this mode.